**We already have QA gates for releases. What does QA even look like when Claude Code is doing the work?**

Claude Academy's AI-native SDLC playbook answers this with evals, which it treats as the AI-native equivalent of stage-gate QA. An eval suite is a set of test tasks that runs whenever the agent's configuration changes. If you swap in a new model or rewrite a prompt, the suite tells you whether the agent still does the work to the same standard as before. Running on every change is the continuous version of the practice. It is not the only option: depending on the use case, some teams may prefer to run the evals offline on a set cadence.